# Why the earnings-analysis skill begins with a date check

Anthropic's GitHub repository anthropics/financial-services contains an agent plugin called earnings-reviewer, and that plugin includes a skill called earnings-analysis. Among the skill's reference files is workflow.md, titled "Detailed Workflow for Earnings Updates," which gives step-by-step instructions for each phase of the earnings update process.

The file opens with a warning before any analysis starts. It calls using outdated earnings data "the #1 mistake in earnings analysis." Its reasoning is that training data is outdated, so it tells Claude never to use earnings data from training, not to rely on its knowledge cutoff, and to search actively for the most recent earnings materials.

Phase 1 of the workflow is Earnings Data Collection, which the file estimates at 30-60 minutes. Step 1 of that phase identifies the latest earnings period and has four parts: searching for the latest release, understanding the company's fiscal calendar, passing a mandatory verification, and handling variations in how companies name their quarters.

The search itself is broken into four mandatory steps. Claude is told first to write down today's date explicitly, in a form such as "Today is October 29, 2024." Next it is to search for "latest earnings," and then to verify the date of the release it found. Last, it is to identify the quarter by reading the title or headline and the release date on the document itself, checking that both the quarter name and the date are recent. The written date from the first step is the reference point against which the release date is measured.